First on the checklist for a new hotel review-digest service: "get a secret string for Claude." The developer is unsure whether that step is required, and whether the same string could also handle adding teammates to the organization.

Both doubts are worth settling before creating anything. Claude Platform has authentication methods that use no key, described under Choose your path on the Authentication page. A Developer API key, a secret created in the Claude Console and sent with each request, is suited to tools that need a key and to servers where no identity provider is available. If the digest service runs where an identity provider exists, a keyless method deserves a look first.

The teammate question concerns a different kind of key. A Developer API key calls Claude, whereas an Admin API key manages an organization.